# Sizing a message-download job on Google Cloud

A team running Claude Models on Google Cloud (Anthropic managed) wants a job that saves each flagged message as soon as a Safety Case arrives. A Safety Case is Anthropic's request that an organization investigate a list of flagged messages. The team's platform is covered: the Safety Cases API supports the Messages API for all models, in beta, on the Claude API, Claude Platform on AWS, and Claude Models on Google Cloud (Anthropic managed).

**The throughput ceiling.** On Google Cloud and on AWS, an organization may send 40 message reads per minute, and reads past that number return a 429 error. The allowance belongs to the organization, so workers share it. Two workers that each send 30 reads per minute total 60, which is 20 too many. Capping each at 20, or putting both behind one shared limiter set to 40, keeps the job inside the limit.

**What goes in the queue.** Only messages that one of the organization's Safety Cases lists can be read. The job should take its `item_id` values from each Safety Case's `transcripts` and ignore other message IDs that appear in the team's logs.

**What needs a different path.** A message sent with a user profile can't be read through the API on either cloud platform. Its content is available as a Transcript file in the workspace's Case bucket, provided that the workspace has one. Adding the `anthropic-user-profile-id` header doesn't get around this. On Google Cloud and AWS, any message read that sends the header fails, so the job leaves it off every request.

**When to run.** Messages expire at `content_expires_at`, at most 28 days after the message's `created_at`, and can become unreadable sooner, so the job starts on arrival.